**Q: Searching a project through the Projects tool sometimes gives me text snippets and sometimes only a list of paths. What's going on? (TypeScript Agent SDK)**

The difference is whether the project's index is available. When it is, the `project_search` method of the `Projects` tool returns RAG (retrieval-augmented generation) results in `hits` and sets `rag: true`. Each hit can include `name`, `doc_uuid` and `text`, all of them optional. When the index isn't available, the method falls back to `docs`, a plain list of path strings.

```typescript
{
  method: "project_search";
  notice?: string;
  rag: boolean;
  hits?: Array<{ name?: string; doc_uuid?: string; text?: string }>;
  docs?: string[];
}
```

In your TypeScript Agent SDK code, branch on `rag`: read `hits` when it's true, and read `docs` otherwise.